`stop_reason`, `retry_status`, `evaluated_permission` and `workflow_run_id` are event fields in Claude Managed Agents (beta) whose spelling depends on the SDK language:

| Field | Java | PHP | C# and Go |
| --- | --- | --- | --- |
| `stop_reason` | `stopReason` | `stopReason` | `StopReason` |
| `retry_status` | `retryStatus` | `retryStatus` | `RetryStatus` |
| `evaluated_permission` | `evaluatedPermission` | `evaluatedPermission` | `EvaluatedPermission` |
| `workflow_run_id` | `workflowRunId` | `workflowRunID` | `WorkflowRunID` |

Java and PHP agree on the first three names and differ on the last one.